Each morning a ski-resort concierge bot gets a warm-up call from a test workspace, sent with the same trail guide that the live workspace uses. The hope is that the first real guest will benefit from work already done.

Whether that helps depends on how Claude API prompt caching separates entries. The cache key is a cryptographic hash of the prompt up to the cache control point, the place where `cache_control` applies. Only a request whose prompt is identical up to that point can access the entry, so a test prompt with different wording misses.

Identical text is still not always enough. On some platforms, caches are isolated between workspaces within an organization, so the test workspace's entry would be out of reach there. Caches are never shared across organizations, even for identical prompts. Sending the warm-up from the live workspace, with the live prompt, avoids both obstacles.